**What do I declare for computer use on Claude Fable 5.2?**

*Porting a desktop automation agent from Claude Opus 5, deployed on Microsoft Foundry. Is swapping the tool name enough, or needed at all?*

The swap is needed, and it isn't the whole job. Claude Opus 5 accepts the earlier `computer_20251124` tool with its beta header. Claude Fable 5.2 responds to that tool with a 400 error on all platforms but Amazon Bedrock, so a Microsoft Foundry deployment is affected.

Declare the computer use toolset, `computer_toolset_20260801`, in its place. Then update your agent loop so that it works with the toolset, since the loop was written for the older tool.